`/setup` is a command in the VideoDB plugin for Claude that sets up VideoDB in a project. The plugin's marketplace listing names three things that it covers: the SDK, the API key and the hosted MCP (Model Context Protocol) server. Once those are handled, the command verifies the connection.

```
/setup
```